**Q: I pointed Claude Code's raw API body logging at a folder and found an `index.jsonl` in there next to the JSON files. What is it, and does it hold prompts?**

Claude Code creates that file when `OTEL_LOG_RAW_API_BODIES` uses the `file:<dir>` form:

```bash
export OTEL_LOG_RAW_API_BODIES=file:<dir>
```

In this mode, Claude Code writes untruncated Anthropic Messages API bodies to `.request.json` and `.response.json` files under the directory. For every response it logs, it also appends a single line to `index.jsonl` in the same place. That line carries no message content. The body files beside it are different: they can contain the full conversation history, including the system prompt, prior user and assistant turns, and tool results. The variable works from your shell, user settings, or managed settings, and is ignored in project and local settings.